# Decision Guide: The Zoom Windows Meeting SDK Could Not Join a Meeting

Use this guide when `onMeetingStatusChanged()` reports `MEETING_STATUS_FAILED` or the message "Join meeting failed: [error code]" appears. The Zoom plugin for Claude treats these as the symptoms of a failed join in its troubleshooting guide for the Zoom Meeting SDK on Windows, and the advice below is drawn from it.

**Is the meeting's timing the obstacle?** Code 7, `MEETING_FAIL_MEETING_NOT_START`, means the meeting has not begun, so wait for the host to start it. Code 6, `MEETING_FAIL_MEETING_OVER`, means it has ended, so join a different meeting.

**Is the meeting full?** Code 9, `MEETING_FAIL_MEETING_USER_FULL`, signals that capacity has been reached. Either wait for a slot or use livestream.

**Is the SDK version the cause?** Code 10, `MEETING_FAIL_CLIENT_INCOMPATIBLE`, means the SDK version is incompatible, and the fix is to update the SDK.

**Does the error point to the network?** `MEETING_FAIL_NETWORK_ERR`, like `AUTHRET_NETWORKISSUE` and initialization timeouts, leads to the firewall. Outbound HTTPS on port 443 must reach `*.zoom.us`, plus `*.zoomgov.com` for government. UDP ports 8801-8810 must be open for media. A proxy that requires authentication is a problem unless it has been configured.

**Is the cause still unclear?** Work through the six-item join checklist:
- The meeting number is correct and has 10-11 digits.
- The password is correct, where the meeting requires one.
- Authentication succeeded before the join attempt.
- The meeting is active because the host has started it.
- Capacity has not been reached.
- With JWT authentication, the user type is `SDK_UT_WITHOUT_LOGIN`.